**Fewer prompts while you're away from a remote task**

A task left running on a remote machine through Claude Desktop can halt because Claude has a question or needs approval, and no permission mode rules that out entirely. You can make it happen less often by permitting more steps in advance. One way is adding allow rules to the remote machine's `~/.claude/settings.json`. The other is running the SSH session in Auto mode.